The Projects setting on a Claude Enterprise project tag controls whether a code is mandatory. When an Owner sets it to "Required," users must set a value for that tag on new projects; choosing "Required" is an optional step when creating the tag. Applying a tag to a project is open to anyone with "Can edit" access to it. That person opens the project, clicks "Add tag" under Tags, selects the tag, and picks or enters a value.